**Is it true that Anything got Claude integrated in a single day?**

Yes. Anthropic's case study says that Anything's team, building with the Claude Agent SDK, had Claude integrated in a day. The Agent SDK is a collection of tools that helps developers build agents on top of Claude Code. Claude Opus 4.6 also performed well enough from the start that the team skipped the weeks of testing and iteration it would typically budget for a new model. The case study sums up the result as "Implementation in days rather than weeks."